A product designer tells Claude that she likes short meetings and keeps the end of her week clear, then wonders which file she should open to check or change that. Under the memory-management skill in Anthropic's productivity plugin, the answer is a single place: the Preferences section of `CLAUDE.md`, the working-memory file in the current working directory. People, terms and projects are split between `CLAUDE.md` and the `memory/` directory, which serves as full storage. A user's own preferences are different, because all of them go in `CLAUDE.md` and none have a counterpart in `memory/`. The skill's sample shows them as a plain list:

```markdown
## Preferences
- 25-min meetings with buffers
- Async-first, Slack over email
- No meetings Friday afternoons
```